Dropdown menus need fixed options, and Rafael, a tools developer at an insurance firm, has been typing guesses such as "admin" and "dev" into his list of access levels for automated accounts.

The Claude API defines the exact strings. When he adds a service account to a workspace with the beta endpoint `POST /v1/organizations/workspaces/{workspace_id}/service_accounts`, the `workspace_role` body parameter has the type `BetaNoBillingWorkspaceRole` and takes one of four values:

- `"workspace_admin"`
- `"workspace_developer"`
- `"workspace_restricted_developer"`
- `"workspace_user"`

Rafael replaces his guesses with these four strings and sends the selected one alongside `service_account_id`. The chosen role governs what the service account can do in that workspace. The request needs an OAuth access token with the `org:admin` scope, and an Admin API key is not accepted.